# Lecture Notes: Dividing Work Across Calls and Zooming Within Images

## 1. When one task becomes several requests

Breaking a task into sequential API calls to Claude is called *prompt chaining*. It is not the default answer to complexity, since adaptive thinking and subagent orchestration let current Claude models (including Claude 4.6 and later) carry out most multistep reasoning internally. Two reasons still justify an explicit chain: you must inspect what comes out of the middle steps, or you must enforce a particular pipeline structure.

## 2. The usual shape of a chain

*Self-correction* is the pattern seen most often. A first call produces a draft, a second has Claude assess that draft against criteria, and a third has Claude refine it using the assessment. Since the steps are separate calls, the application can log, evaluate, or branch at any point.

## 3. A visual case

Consider transcribing a set of photographed railway timetables. Claude Opus 4.5 and Claude Opus 4.6 suit the job: their vision improves on previous Claude models, with better image processing and data extraction, particularly when several images share the context. The same gains make their reading of screenshots and UI elements in computer use more reliable. Had the timetables been filmed, the video could be split into frames and analyzed that way.

Small print invites a further technique. Give Claude a crop tool or an agent skill so that it can "zoom" in on the region that matters. Testing has shown consistent uplift on image evaluations from this, and Anthropic provides a recipe at https://platform.claude.com/cookbook/multimodal-crop-tool.

## 4. Putting them together

If an editor wants to see each transcription's review before publication, chain the calls: draft the table, review it against criteria such as "every departure has a platform number", then refine. The application can branch after the review and send doubtful tables to the editor.